**Fields of the Workspace object in the Archive Workspace example response (Claude API)**

Archive Workspace, the Claude API endpoint at `POST /v1/organizations/workspaces/{workspace_id}/archive`, returns a Workspace object. Its example response has eleven top-level fields: `id`, `archived_at`, `compartment_id`, `created_at`, `data_residency`, `display_color`, `external_key_id`, `name`, `tags`, `type` and `user_profile_id`. Three of the example values start with a prefix: `id` begins with `wrkspc_`, `external_key_id` begins with `ekey_`, and `user_profile_id` begins with `uprof_`.